**Decision guide: does the Railway plugin for Claude Code fit your setup?**

The Railway plugin lets Claude Code deploy and manage apps, databases and infrastructure on the Railway platform. Four checks help decide whether it suits a project.

**Check the areas you need managed.** The plugin handles Railway services, environments, deployments, databases, object storage, networking and observability. A task that falls under one of those seven headings is within its stated scope.

**Check your stack against the supported list.**

| Need | Supported by the plugin |
|---|---|
| Databases | Postgres, Redis, MySQL, MongoDB |
| Object storage | S3-compatible storage buckets |
| Networking | Custom domains, private networking |
| Geography | Multi-region deployments |

**Check how it talks to Railway.** The approach is CLI-first, meaning the command-line interface is the primary route. The plugin uses the `railway` CLI with JSON output for reliable automation. For advanced operations it falls back to Railway's GraphQL API, so a team should expect both kinds of call, with the CLI as the usual one.

**Check the approval model.** Railway CLI and API commands are auto-approved by a hook built into the plugin, which removes the need to confirm every command by hand. Auto-approval stops at destructive actions: those still need the user's explicit confirmation. A team that wants fewer interruptions during routine work gets that from the hook. A team that prefers to review every command should know before installing that non-destructive Railway commands are approved automatically.